**Can I have an upload to Claude's Files API clean itself up after ten minutes? Or, at the other extreme, after six months?**

Neither value fits the allowed range. Automatic expiry is requested with the `expires_in_seconds` form field at upload, an integer between 3,600 (1 hour) and 7,776,000 (90 days). For a shorter or longer lifetime, call `DELETE /v1/files/{file_id}` yourself; a file uploaded without the field persists until you delete it that way.

Expiration is a lifecycle feature and not a guaranteed-deletion control. After the file's `expires_at` timestamp, its content is no longer retrievable through the API, but the underlying content may be retained for a limited period for safety review before permanent deletion.